**Matching an authentication task to a Descope skill**

Adding Descope login to an application is the job of `descope-auth`, while auditing authentication and authorization falls to `auth-review`. Migration questions go to `auth0-to-descope` for Auth0 and to `azure-ad-b2c-to-descope` for Azure AD B2C. React custom UI on top of a Descope flow belongs to `descope-byos-builder`, and FGA (fine-grained authorization) schema work to `descope-fga-schema`. All six skills come with the Descope plugin in the Claude marketplace.